**Is the plugin's bundled MCP server actually connected?**

A Claude Code plugin can ship its own MCP server, and that server can be configured yet never establish a connection. To tell a working server from a stuck one, look at the status Claude Code reports for it: connected means healthy. The command that displays this status is `/mcp`, entered at the Claude Code prompt during a running session.